**Q: I just started with the Claude Agent SDK and read that it can undo an agent's file edits. Is there a small demo that lets me see it happen before I use it on a real project?**

A: Yes. The feature is file checkpointing, which backs up files before the Write, Edit or NotebookEdit tools change them so you can rewind later. Install the Claude Agent SDK first. Then create a small utility file, `utils.py` for Python or `utils.ts` for TypeScript, holding a few functions such as `add`, `subtract`, `multiply` and `divide`. The demo script has the agent add doc comments to that file and then asks whether to rewind. Answering yes restores the file to its original state. A condensed Python version:

```python
import asyncio
from claude_agent_sdk import ClaudeSDKClient, ClaudeAgentOptions, UserMessage, ResultMessage


async def main():
    options = ClaudeAgentOptions(
        enable_file_checkpointing=True,
        permission_mode="acceptEdits",
        extra_args={"replay-user-messages": None},
    )
    checkpoint_id = None
    session_id = None

    async with ClaudeSDKClient(options) as client:
        await client.query("Add doc comments to utils.py")
        async for message in client.receive_response():
            if isinstance(message, UserMessage) and message.uuid and not checkpoint_id:
                checkpoint_id = message.uuid
            if isinstance(message, ResultMessage):
                session_id = message.session_id

    if checkpoint_id and session_id:
        response = input("Rewind to remove the doc comments? (y/n): ")
        if response.lower() == "y":
            async with ClaudeSDKClient(
                ClaudeAgentOptions(enable_file_checkpointing=True, resume=session_id)
            ) as client:
                await client.query("")
                async for message in client.receive_response():
                    await client.rewind_files(checkpoint_id)
                    break


asyncio.run(main())
```